While examining a protein in Claude Science on a computer, a user may find a view worth returning to later in the same exploration. Selecting **Scenes** and then **Save scene** keeps it, though only until the page is reloaded, because saved scenes do not survive a reload. Giving the protein's chains a different color or style is a separate task, done through **Properties** in the same viewer.